**Starting every session with pandas and plotly ready**

An analysis agent on Claude Managed Agents can skip pip install and begin analyzing at once if its libraries are declared in advance in a reusable container spec. That spec also sets network access, where `unrestricted` opens the whole internet and should give way to a host allowlist in production. The spec is called an environment, and Python code creates it with `client.beta.environments.create`:

```python
env = client.beta.environments.create(
    name="cookbook-data-analyst-env",
    config={
        "type": "cloud",
        "networking": {"type": "unrestricted"},
        "packages": {"type": "packages", "pip": ["pandas", "plotly"]},
    },
)
```